Only one model in the current Claude lineup defaults to `high` effort on the Claude API, and it is also the most expensive one, billed at a base $40 per million tokens of output and $8 per million tokens of input. That model is Claude Fable 5.2. It pairs always-on adaptive thinking (the model sets its own amount of thinking, steered by effort) with 1M tokens of context and a 128K synchronous output limit. Its knowledge is most extensive and reliable through June 2026.